**I'm on a Claude subscription, so everything in Claude Code gets the one-hour prompt cache, subagents included, right?**

Subagents are not included. Claude Code picks a cache lifetime (TTL) per request from two buckets: the main conversation and everything else. On a subscription within your plan's included usage, the main conversation defaults to one hour. Subagents fall outside that bucket, so they get five minutes even on a subscription until you choose a longer TTL.

To change it, set the `subagentPromptCacheTtl` setting or the `CLAUDE_CODE_SUBAGENT_PROMPT_CACHE_TTL` environment variable to `1h`. These require Claude Code v2.1.242 or later and apply to the whole "everything else" bucket, which also covers workflows, in-process teammates, forks, compaction, and session titles.